**Q: Contentsquare plugin for Claude: how many tools, what kinds?**

The Claude marketplace listing for the Contentsquare plugin names 21 tools. Grouped by their names, they break down like this:

- Six compute tools, such as `computeFunnel` and `computeJourney`.
- Three top-error tools, such as `getTopErrorsByImpactOnGoal`.
- Two top-page tools: `getTopPagesBySessionsWithErrors` and `getTopPageGroupsByLostConversions`.
- Three search tools: `searchMappings`, `searchGoals` and `searchSegments`.
- Four recommendation tools, such as `recommendGoals`.
- Three others: `getPageGroupsForMapping`, `list-projects` and `submitMcpFeedback`.

Contentsquare is listed as an experience analytics platform for digital businesses, and its plugin is meant for asking Claude natural language questions about your analytics.